Buy-side clients who believe an asset purchase comes free of the seller's liabilities can be surprised by successor-liability analysis. Liability may still pass to the buyer under the "product line," "mere continuation" or "de facto merger" doctrines, even though the transaction is an asset deal. That caution is written into `diligence-issue-extraction`, the data-room review skill in the corporate-legal plugin of Anthropic's claude-for-legal GitHub repository.